Should the process that runs your agent's tool calls stay up continuously, or should a webhook set it going? Claude Managed Agents allows either for self-hosted sandboxes, the beta feature that places tool execution on infrastructure you control. The process in question is the environment worker, and answering the question means choosing its deployment pattern: always-on and webhook-triggered are two examples of such patterns.